**How do I clear a false positive?**

*Risk detection flagged a session of my self-hosted Claude Managed Agents agent. I read it and the agent did nothing wrong. How do I get rid of the flag, and can I bring it back if I change my mind?*

A mistaken flag can be dismissed. The agent's findings are grouped by session, so find that session's row, open its menu (⋯), and click **Dismiss session**.

As for changing your mind: no, a dismissal can't be undone. Check the evidence before you click. The **From the transcript** part of the finding shows excerpts, and if you haven't read the entire session yet, you can open an excerpt and click **Open session** to see all of it.